Nobody at the bakery-supply wholesaler expected a follow-up question. A developer said he needed a secret so that the order-confirmation drafter could call Claude from a server with no identity provider, and his colleague asked, "Which type?"

The colleague has a point. On Claude Platform, the key that calls Claude is a Developer API key, a secret sent with each request to APIs such as Messages, Files, and Managed Agents. Developer API keys come in several types, with personal keys and service account keys among them. A service account is a named identity in an organization that isn't a person.

Both are types within the Developer API key category, which the Claude Console labels simply "API key." They are distinct from the Admin API key, which manages an organization and can't call Claude.